**Pull requests created after the push**

Suppose Claude pushes a branch in a Claude Code background session and only afterward creates the pull request, perhaps through the GitHub REST API. The session's row in the research-preview agent view can still get its link. After the push, later `git`, `gh`, `glab`, or `curl` commands in that same directory trigger retries, up to five of them, and the link appears once one locates the pull request. The mechanism is a branch lookup with `gh pr view`, which also runs when Claude uses `gh pr checkout`.